**I just installed the ai-governance-legal plugin and haven't configured anything. I can run policy-starter right away and get a generic draft, can't I?**

No. The policy-starter skill in Anthropic's claude-for-legal repository tells Claude to always read your practice profile before drafting. That profile is the file describing your team's AI role, commitments and governance, and it sits at:

```
~/.claude/plugins/config/claude-for-legal/ai-governance-legal/CLAUDE.md
```

If the profile is unpopulated, the skill instructs Claude to stop and send you to the plugin's first-run interview:

```
/ai-governance-legal:cold-start-interview
```

Once that interview has filled in the profile, policy-starter has the context it adapts the draft to.